**`/model` and retired models**

The `/model` command in Claude Code, Anthropic's agentic coding tool for the terminal and IDE, was changed in version 2.1.336 to leave out retired models. There is one exception to the rule: if the model in use is itself retired, `/model` does not leave that one out.

```
/model
```